GitHub hosts Claude for Foundation Models at https://github.com/anthropics/ClaudeForFoundationModels. The repository contains the source code of the Swift package, a runnable example and the issue tracker. The package is in beta and conforms Claude to the `LanguageModel` protocol of Apple's Foundation Models framework, so an app can use Claude with the same `LanguageModelSession` API that serves Apple's on-device model.